`session_id` is the keyword argument shared by the delete and archive calls for Claude Managed Agents (beta) sessions in Anthropic's Python SDK. Its value has the form `sesn_...`, for instance `"sesn_011CZxAbc123Def456"`. The argument is common, but the operations are not: `delete` deletes the session and `archive` archives it, each through its own method.

```python
# Delete a session
client.beta.sessions.delete(session_id="sesn_011CZxAbc123Def456")

# Archive a session
client.beta.sessions.archive(session_id="sesn_011CZxAbc123Def456")
```